**`cache_control` on a content block**

`cache_control` is an optional field on Claude Messages API content blocks, such as text blocks, that creates a cache control breakpoint for prompt caching at that block. Its `type` is `"ephemeral"`. An optional `ttl` sets the breakpoint's time-to-live to `"5m"` (5 minutes) or `"1h"` (1 hour), and `"5m"` is the default.

```json
{"type": "text", "text": "Hello, Claude", "cache_control": {"type": "ephemeral", "ttl": "1h"}}
```